**Keeping a quiet MCP stream open**

A long-lived stream on the Streamable HTTP transport of the Model Context Protocol (MCP), revision 2026-07-28, can go quiet, and the response stream of `subscriptions/listen` is the main case. During the silence an intermediary or a client idle timeout may close the connection. Servers are encouraged to prevent this by sending, at intervals, a line that starts with a colon, such as `:\r\n`. Clients must skip it and never flag it as malformed, since in Server-Sent Events (SSE) it is a comment line.